The `morning-plant-pulse` skill, which publishes a site's Operations Command Center dashboard in the Claude for Manufacturing plugin, restricts how Claude describes the result. Claude may say "updated" only when the publish returned a URL in that same run. It is never to say "shared," "scheduled" or "posted," since the dashboard stays private until the user shares it and the pulse never shares it. The skill's reason is that saying "updated" without a URL from this run tells the meeting to trust a page nobody rebuilt.